Placement of `cache_control` follows one rule in Claude Messages API prompt caching: it is attached to the last block of the stable prefix. The stable prefix is the opening part of the prompt that stays the same from one request to the next. With two unchanging system blocks, the second one carries the marker.

```json
"system": [
  {"type": "text", "text": "<fixed instructions...>"},
  {"type": "text", "text": "<fixed reference text...>", "cache_control": {"type": "ephemeral"}}
]
```